An operations analyst at a shipping company can't turn her Claude artifact, a shift planner, into a desktop program. A friend at a small design studio did it with no setup at all, and she wants to know why her case differs.

The default for installing Claude artifacts as apps depends on the plan. Her company is on an Enterprise plan, where this beta feature is off until an Owner turns it on. Her next step is to ask an Owner to enable it. After that, she can select "Install as app" in the artifact's menu in Claude Desktop.

The studio is on a Team plan, where installing is on by default. That default isn't universal, because some organizations on Team plans start with it off.